Claude Opus 5 (`claude-opus-5`) supports forced tool use, so it accepts the `tool_choice` type `any`. Pairing that type with `disable_parallel_tool_use` set to `True` makes it call exactly one tool. In this Python SDK request, `tools` holds the application's tool definitions:

```python
client = Anthropic()

response = client.messages.create(
    model="claude-opus-5",
    max_tokens=1024,
    tools=tools,
    tool_choice={"type": "any", "disable_parallel_tool_use": True},
    messages=[
        {
            "role": "user",
            "content": "What is the weather in San Francisco and New York?",
        }
    ],
)
print(response.content)
```